**Q: There's a tolerance on our intake form and nobody noted where it came from. It looks reasonable, so Claude for Manufacturing will price to it, won't it?**

No. The quote-build skill tells Claude to block any spec on the intake form that has no source reference, and it makes no exception for a value that looks plausible. Its reasoning is that an unsourced tolerance is an inference, and inferences get priced and then committed to contractually. So the tolerance in your example is blocked because nothing records where it came from.